Whether a departed participant's data enter the analysis can depend on why that person withdrew or was discontinued, so the reason needs to be captured. The analytic handling of such participants is described in Section 9, the statistical part of the protocol, while their replacement, if the trial permits it, is discussed alongside the withdrawal rules. This division of content is specified in Section 7.2 of the NIH/FDA protocol template that the clinical-trial-protocol skill in Anthropic's anthropics/healthcare repository uses.